Before the volunteer treasurer of a rowing club lets Claude near the club's post, she asks a practical question: what can it change, as opposed to merely look at? She also wonders whether there is any way to call off a request to destroy a letter.

The tool list of LZ Virtual Mail, which brings LegalZoom Virtual Mail's digitized postal mail into Claude, speaks to both. For tags it includes `apply_mail_items_tags`, `create_mail_item_tag` and `delete_mail_item_tags`. Moving mail is covered by `move_mail_items`, and read status by `mark_mail_items_read` and `mark_mail_items_unread`. Two cancellation tools are listed too, `cancel_mail_items_scan` and `cancel_mail_items_shred`, and the second is the one that matches her worry. Some features depend on the club's account, plan, verification status and the actions available for each mail item.